Eight months ago, a chemist described her new coating in a public conference talk. Her company sells in Europe and Japan as well as the US, and the attorney skimming the screening memo cannot afford to find that talk buried in a table row.

The invention-intake skill in Anthropic's claude-for-legal ip-legal plugin gives urgent cases urgent flagging. When the screen hits a US public disclosure within the past year, or any public disclosure with foreign rights in scope, Claude says so at the top of the memo. The bottom line comes first, followed by: "Time-sensitive — US bar runs [date], foreign rights already at risk." The skill calls this the kind of finding a lawyer needs to see in the first three seconds. The US one-year clock is running, and most countries outside the US apply an absolute novelty bar.